A privacy lawyer has installed several community add-ons and asks whether they will start changing on their own whenever their authors publish revisions. According to the notes in the README of the Legal Builder Hub plugin, in Anthropic's claude-for-legal repository, auto-update is off by default. She can turn it on per skill, one at a time, if she trusts where that skill comes from.

The same README's security discussion sets conditions on updates, since the hub treats each one as a trust decision. The auto-updater pins to commit SHAs rather than mutable tags, shows the full diff including hooks and MCP changes, and requires explicit approval per update. It states, "There is no auto-apply mode." To check her installed skills for updates, she runs:

```
/legal-builder-hub:auto-updater
```